Following a rebrand, the messages that a meal-planning app sends through Stytch still carry the old company name. Amara, the product manager, wants to see every stored message design, revise some, add a new one and drop an unused one.

In Stytch these are Email Templates, and the Stytch MCP Server has four tools for them. The server comes with the Stytch plugin in the Claude marketplace, and it enables AI assistants to programmatically manage a Stytch Project.

```
createEmailTemplate
getAllEmailTemplates
updateEmailTemplate
deleteEmailTemplate
```

Amara's cleanup begins with `getAllEmailTemplates`, which retrieves the existing templates. The ones with the outdated name are changed through `updateEmailTemplate`. The new design is added with `createEmailTemplate`, and the template that nobody uses is removed with `deleteEmailTemplate`.